Claude Opus 5.5 has thinking always on, and the model decides how much to think from the request and from the effort level, a setting whose higher values make it think longer. Anthropic therefore recommends deleting "think hard" and "think carefully" from prompts. When Anthropic removed those lines in its testing, replies started sooner and showed no clear drop in quality.